`IMeetingShareCtrlEvent` is the event interface for screen share detection in the Zoom Windows Meeting SDK. The SDK architecture guide in the Zoom plugin of anthropics/knowledge-work-plugins places it in the header `meeting_sharing_interface.h` and shows it declaring one pure virtual callback, `onSharingStatus`. That callback takes two parameters: a `SharingStatus` value named `status` and an `unsigned int` named `userId`.

```cpp
class IMeetingShareCtrlEvent {
    virtual void onSharingStatus(SharingStatus status, unsigned int userId) = 0;
};
```